If you already know how to write the `hooks` entry in a Claude Code settings file, you know the format a plugin uses for hooks, because the shape is identical. In a plugin, that configuration becomes the value of a top-level key named `"hooks"`. The file that contains the key is `hooks/hooks.json`, saved in the plugin's own directory, known as the plugin root.